# Troubleshooting: things that won't start after a self-hosted Claude Managed Agents upgrade on Kubernetes

## The servers stay at zero replicas

This happens when the servers are autoscaled and you stopped them for an upgrade, a rollback, or a restore. The server's usual `helm upgrade` command doesn't bring them back up, so it has to run twice in a row.

For the first run, append these options:

```bash
--set server.autoscaling.enabled=false --set server.replicas=2
```

Should that run fail, retry with the options still attached. Wait until the servers are ready, then run the command a second time without the options. The second run re-enables autoscaling, and the server count dips to one for a short time.

## The servers lack privileges on new tables

Check whether migrations run under a database role separate from the one that the servers use. In that setup, the servers can't start without privileges on new tables. Set `migrate.grantTo` in the server values file to the servers' role. The Docker Compose counterpart is `store.migrate_grant_to` in `compose.config.yaml`. This step recurs with every upgrade.

## Sandbox pods don't start

If the deployment uses the Files API to move files in and out of sandboxes, confirm that the `cma-filesync` image was built from the new archive and pushed. The pods depend on that image to start.

## Sessions fail to start or lack features

A custom sandbox image that has fallen behind the release can cause either symptom. Compare your Dockerfile with the new archive's `kubernetes/sandbox/Dockerfile`, then rebuild and push your image.